Recording a stock-quote lookup in a trace for the claude-api skill's eval report takes three entries after the user's question: the request to the tool, the value it returned, and the Claude app's reply.

```json
{"role": "tool_call", "name": "get_quote",
 "content": "{\n  \"symbol\": \"AAPL\"\n}",
 "thinking": "Need the current price."},
{"role": "tool_result", "content": "{\"price\": 187.42}"},
{"role": "assistant", "content": "AAPL is trading at $187.42."}
```

Both the `symbol` argument and the `price` result are serialized into strings rather than embedded as JSON objects. They occupy the `content` field of the `tool_call` and `tool_result` turns in `traces/<id>_rep<k>.json`.